The **Turn off Security Center** command sits in the actions menu at the end of the header row on claude.ai's Security posture page. Only an **Owner**, a **Primary owner**, or a member whose custom role has **Owner access** can turn the page off. The effect reaches beyond the page: afterward, the Compliance API's Security posture endpoint returns 404 for the organization until the page is turned on.